**Which credential to prepare before running a Managed Agents Terraform example**

An API key or profile for the target workspace is what a user should have ready before running most of Anthropic's Terraform examples for agents. AWS credentials are needed in a single case, the `bedrock` example. This rule covers the Claude Managed Agents group of examples in the Anthropic Terraform provider's repository, anthropics/terraform-provider-anthropic. The Organization group is different: it lists an `org:admin` profile, or for its `quickstart` an Admin API key as an alternative.